**`anthropic.Anthropic()` in the Message Batches setup (Python)**

`anthropic.Anthropic()` creates the Python SDK client through which the Claude Cookbook's batch processing tutorial, published October 8, 2024, calls the Message Batches API, Anthropic's API for processing many Messages requests asynchronously. The tutorial first installs the `anthropic` package in a notebook cell with `%pip install anthropic`. It then imports `time` and `anthropic`, stores the client in `client`, and puts the model ID `claude-sonnet-5-5` in a constant called `MODEL_NAME`.

```python
%pip install anthropic
import time
import anthropic
client = anthropic.Anthropic()
MODEL_NAME = "claude-sonnet-5-5"
```